# Two Kinds of Evidence on Claude's Product Page: A Comparison

Anthropic's Claude product overview claims that Claude is a collaborator for real tasks rather than only questions. By this account, a person grants access to chosen files and tools, describes the goal in plain language, and receives real documents, spreadsheets or slides to review, edit and approve. The page supports the claim with illustrative finance scenarios and with a customer's testimony.

| | Finance scenarios | HubSpot testimony |
|---|---|---|
| Whose account | Anthropic's, using sample data | Sarah Caruthers, Senior Customer Success Manager, HubSpot |
| Inputs | An earnings transcript and filing, regional exports, a headcount plan | A call transcript, a couple of knowledge-based articles, historical reporting |
| Results | A slide, a consolidated summary, an updated budget | A first output in her voice, an analysis of weekends |

**The scenarios.** In the first, Claude turns an earnings transcript and filing into a PowerPoint slide backed by a comps table in Excel. In the second, regional exports that each have their own format become one summary in Claude for Excel, with variances flagged. In the third, Claude rolls an H2 budget forward under a new headcount plan, also in Claude for Excel, and attaches flags and notes to each cell it changed.

**The testimony.** Caruthers said of Claude's first output, "It genuinely felt like it was my voice. I felt that I was working with a strategic partner." She also described a hospitality business struggling with revenue. Claude took its historical reporting and identified the best-performing weekends and those that performed less well, work she called "so far beyond my typical role as a CSM."